# What the `anthropic` gem brings to a Ruby project

The Anthropic Ruby SDK is the library through which Ruby applications call the Claude API. Its runtime requirement is Ruby 3.2.0 or higher, and one Bundler command records it in the application's `Gemfile`:

```bash
bundle add anthropic
```

Two layers of the gem are worth knowing. At the top are its types and docstrings, which are comprehensive and come in three formats: YARD, RBS, and RBI. At the bottom is the HTTP transport, which is `net/http` from Ruby's standard library. Connection pooling on top of that transport comes from the `connection_pool` gem.

Application code reaches the API through an `Anthropic::Client` object. The client takes its key from the `ANTHROPIC_API_KEY` environment variable by default, so these two lines behave the same way:

```ruby
anthropic = Anthropic::Client.new(api_key: ENV["ANTHROPIC_API_KEY"])
anthropic = Anthropic::Client.new
```

With a client in hand, `messages.create` sends a conversation to a model and returns a message:

```ruby
message = anthropic.messages.create(
  max_tokens: 1024,
  messages: [{role: "user", content: "Hello, Claude"}],
  model: Anthropic::Model::CLAUDE_OPUS_5_6
)

message.content.each do |block|
  puts block.text if block.type == :text
end
```

The reply's `content` is a collection of blocks, and each block has a `type`. Comparing that type with the symbol `:text` selects the blocks whose `text` should be printed. The `model` argument accepts either a constant, as above, or a symbol: `:"claude-opus-5-6"` names the same Claude Opus 5.6 model.